Step 1 of the `/chronology` skill in Anthropic's claude-for-legal repository (litigation-legal plugin) identifies document sources, and in `--matter` mode it follows a set order. First come paths the user provides in the session: file paths, drive links and email exports. Next is the default matter folder, expanded for the matter's slug. Third are the declared sources in CLAUDE.md's `Document storage` table, filtered to those the matter might touch. If the result looks thin, Claude is told to say the chronology will be incomplete and ask for more, such as key emails, contracts, internal memos or production letters.